If Claude makes four browser calls in a turn and the second fails, the next request still carries four answers: two from the driver and two marked as not executed, ordered like the calls. A Python loop over the beta browser toolset, written without the SDK tool runner, sends them together in one message, after first storing Claude's complete response.

```python
messages.append({"role": "assistant", "content": response.content})
# run or skip each call, filling results
messages.append({"role": "user", "content": results})
```

The response is the `assistant` message, and the `tool_result` blocks form the `user` message.